An integration tester already has permission to read and edit variables in Zoom Contact Center and now wants to look at the log entries kept for them, then clear one left over from a test. She assumes her existing permissions include that.

The Zoom plugin for Claude, in the `anthropics/knowledge-work-plugins` repository, shows otherwise in its classic OAuth scope reference, `classic-scopes.md`. Variable logs have their own scopes, separate from `contact_center_variable:read:admin` and `contact_center_variable:write:admin`. The scope `contact_center_variable_log:read:admin` ("View variable log information") covers List variable logs and Get a variable log. The scope `contact_center_variable_log:write:admin` ("Manage variable log information") covers a single API, Delete a variable log. To find the test entry she adds the log read scope and calls List variable logs, and to remove it she adds the log write scope and calls Delete a variable log.